During a session with Claude Code, a research scientist named Omar fixed a typo in a data file that had broken a single run of his analysis. He worries that saving the session's lessons will fill his project notes with trivia like that.

The `/revise-claude-md` command, part of the claude-md-management plugin in Anthropic's claude-plugins-official repository, addresses this in its drafting step. When writing additions for CLAUDE.md, the project memory file, Claude is told to avoid three things:

- Verbose explanations
- Obvious information
- One-off fixes unlikely to recur

Omar's typo belongs to the third category, so the instructions say to leave it out. The same step explains that CLAUDE.md is part of the prompt and that brevity matters, and the command's stated goal is context that would help future Claude sessions be more effective.